Two background jobs in a music mastering app finish together, just as the musician types a question. A minute afterward, one job's worker emits a stray "temp files cleaned" line. The developer needs to know how to arrange the message and what to do with that line.

Async tools on the Claude API, on models that support them, deliver such output as late results: `tool_result` blocks sent after a call's first, running result. All `tool_result` blocks precede any text in the `user` message, and their order relative to each other is free.

```json
{
  "role": "user",
  "content": [
    { "type": "tool_result", "tool_use_id": "toolu_03", "content": "Track 2 mastered." },
    { "type": "tool_result", "tool_use_id": "toolu_01", "content": "Track 1 mastered." },
    { "type": "text", "text": "Which one is louder?" }
  ]
}
```

Both results lack `status`, so both are final. A call takes nothing after its final result, which means the cleanup line is dropped. (On Claude Haiku 5.5, send the results first and the text after Claude's response.)